**Q: I operate the gateway for our Claude Code users. Is there a way to reject anyone whose client skipped our organization's settings? And can I see where requests come from?**

Claude Code 2.1.340 (December 8, 2026) covered both. The gateway setting you want is `managed.require_loaded_settings`, which refuses requests from people whose Claude Code hasn't loaded your organization's settings. For visibility, the same release extended the gateway's audit events: it added sign-ins, along with the IP address and the user agent of each request. Both changes were gateway additions in that version.